A help desk technician, Sam, gets tickets from employees who signed in with claude.ai accounts but whose Claude Code prompts are refused. Three messages mean the same underlying thing: Claude Code refused the request and didn't send the user's claude.ai login. Each has its own fix.

| Message begins | What to do |
| :- | :- |
| `Your organization's settings need an update` | Ask the administrator to fix the API key helper configuration |
| `Couldn't load your organization's settings` | Check the connection, then restart Claude Code; tell the administrator if the message comes back after a restart |
| `Restart Claude Code to finish signing in` | Restart Claude Code |

Sam asks each employee for the exact wording. The first message goes to the administrator straight away, the second goes there only if it survives a restart, and the third needs just the restart.